**`enabled: true` on `web_search` and `web_fetch`**

`web_search` (finds pages) and `web_fetch` (reads a URL) are tools in the Claude Managed Agents prebuilt toolset, `agent_toolset_20260401`. An agent that looks things up online needs the relevant one set to `enabled: true` in the toolset's `configs`:

```yaml
configs: [{name: web_fetch, enabled: true}, {name: web_search, enabled: false}]
```

That example permits reading URLs only. When the environment uses `limited` networking, a second step applies: the sites that the tool must reach go in the environment's `allowed_hosts`.